**How an attacker's Zoom account ends up linked to a victim's app account**

An attacker can gain access to a victim's app data if an OAuth flow omits the `state` parameter. The app ends up linking the attacker's Zoom account to the victim's app account because it exchanged an authorization code that belonged to the attacker. To get there, the attacker starts an OAuth flow, collects the code from the callback, and lures the victim into opening the callback URL with that code attached. This Cross-Site Request Forgery (CSRF) scenario is the one given in `skills/oauth/concepts/state-parameter.md`, part of the partner-built Zoom plugin for Claude.